Claude, Anthropic's AI model, powers the self-healing architecture of Doppel, a social engineering defense platform sold through Claude Marketplace. Doppel's listing there states the intended effect for customers in these words: "your security stack gets stronger with every decision." The same listing describes Doppel as defending people, AI agents, and brands against multi-channel phishing, impersonation, and fraud.